`@Claude !restart` is the Claude Tag command used in Slack to continue after a denial by Inference hooks, the Claude Enterprise feature that asks an organization's AI security server to allow or deny requests. First, the user edits the denied Slack message, or deletes it if it is a reply. They then send the command on its own wherever Claude was answering: in that thread, or at the channel's top level. The order matters because the new session rereads the messages still in Slack.

```
@Claude !restart
```